**Sharing one set of hints across two Ruby MCP tools**

Two tools that both fetch data from the National Weather Service (NWS) API and change nothing can carry identical annotation hints: read-only true, destructive false, idempotent true, open-world true. The Ruby weather example for the Model Context Protocol defines those values once and expands them into each tool class with a double splat. The constant is named `WEATHER_TOOL_ANNOTATIONS`.

```ruby
WEATHER_TOOL_ANNOTATIONS = {
  read_only_hint: true, destructive_hint: false,
  idempotent_hint: true, open_world_hint: true
}.freeze

class GetAlerts < MCP::Tool
  tool_name "get_alerts"
  annotations(**WEATHER_TOOL_ANNOTATIONS)
end
```